**How do I turn `workflow_run_phase_id` into something a person can read?**

Look it up in the list you received when the run was created. In Claude Managed Agents (beta), `workflow_run.created` carries `phases`, the phases that the dynamic workflow declares, each with an `id`, a `name` and a `description`. The `workflow_run.phase_started` event has no name, only the id. In Python, with both events as dicts:

```python
names = {p["id"]: p["name"] for p in created["phases"]}
phase_id = started["workflow_run_phase_id"]
label = names.get(phase_id, phase_id)
```

Today the id always matches an entry in `phases`, but the API doesn't promise that every started phase is listed. The second argument to `get` covers that by falling back to the id. Keep one such map per `workflow_run_id`.